**Q: Minimum OS and Xcode versions for Claude for Foundation Models?**

You need Xcode 27 (beta) to build, and the app must run on iOS 27, macOS 27, visionOS 27, or watchOS 27. All four OS releases are in beta. The version floor comes from Apple's side: those are the releases whose Foundation Models framework supports server-side language models. Claude for Foundation Models is a Swift package that presents Claude to the framework as exactly that kind of model, so it depends on this support. The package is itself in beta on the Claude API, and its APIs might change during that period.